**Copied the `uprof_` ID character for character, and it works in one of our Anthropic organizations but returns `400` in the other. Who can fix that?**

Your Anthropic account team can. A user profile, the record that identifies one end customer's traffic, belongs to the organization that created it. Outside Microsoft Foundry, the ID check can fail with a `400` of type `invalid_request_error` when the request and the user profile come from different organizations, however correct the ID's format is.

Owning both organizations doesn't prevent this. One on the Claude API and another on Claude Platform on AWS still count as two. Ask your account team to have one organization share its user profiles with the other.